**Q: If we leave the optional analytics switched on in Claude Desktop, where does that traffic go?**

It goes to two hosts, which Claude Desktop on third-party (3P) needs while `disableNonessentialTelemetry` is `false`. Analytics events use `claude.ai`. The second host, `api.anthropic.com`, receives Claude Code usage telemetry and serves Anthropic's list of plugins, which Claude Code checks for plugin updates.

There is one provider-specific addition. On the Gateway and Claude API inference providers only, `api.anthropic.com` also supplies Anthropic's list of MCP servers, which Claude Code reads when it starts. Allow both hostnames on your perimeter firewall for HTTPS on port 443.